Checkout at a florist's online shop includes a step where Claude writes a gift-card message. When an order feels slow, the C# developer wants to open that order's trace and find the Claude activity inside it, under the step that caused it.

With OpenTelemetry tracing, placement of the call does the linking. A span is a timed record of one operation, and spans can contain other spans. Making the Anthropic C# SDK call while one of your own spans is open yields three levels: your span on the outside, the SDK span within it, and the Claude API span within that. This containment is what connects Claude API spans to your traces.

```csharp
var source = new ActivitySource("MyService");

using (source.StartActivity("write_gift_message"))
{
    var message = await client.Messages.Create(parameters);
}
```

The tracer provider needs both `"MyService"` and `com.anthropic.sdk.csharp*` added with `AddSource`.